Workflows of 10-15 sequential tool calls separated the candidates in one security company's comparison of model providers: alternatives lost context, while Claude stayed coherent and kept following instructions. The comparison relied on the company's own internal security-focused benchmarks, and performance on complex, multi-step agentic workflows decided the outcome. As the claude.com case study reports, this evaluation led Cogent to put Claude Opus and Haiku models into production.